**`my-skill/SKILL.md`: the layout for an uploaded skill**

`my-skill/SKILL.md` shows how to arrange a skill for a self-hosted Claude Managed Agents server: every file of the skill sits inside a single top-level folder, here `my-skill`.

```text
my-skill/SKILL.md
```

The layout matters because uploads are how agents on that server get skills. The prebuilt skills used in the hosted Skills guide's examples aren't available when you self-host, so you upload custom skills in their place.